**`/v1/organizations/webhooks` on the Claude API gives me not found. Typo in my path?**

That path is right. A `404` is what you get when organization webhooks, the beta feature (header `webhooks-2026-10-07`) that sends organization events to your URL, aren't turned on for your organization. Go through these cases in order, because the first match decides:

1. **HIPAA readiness is enabled.** The organization can't use the feature, whatever else is true of it.
2. **The organization can use customer-managed encryption keys.** It has organization webhooks.
3. **Anything else.** Ask your Anthropic account team for access.

An organization that has only customer-owned storage falls into the third case. Storage alone doesn't grant access, even though storage events are among the event types.